**What does a CI machine need before it can run plugin evals?**

*First time wiring Claude Code plugin tests into a pipeline. The runner is a blank container. What has to be on it for `claude plugin eval` to work?*

The runner needs a Claude Code install and credentials in the environment. Plugin evals require Claude Code v2.1.269 or later, which `claude --version` confirms.

For credentials, set something like `ANTHROPIC_API_KEY`, or your cloud provider's variables if you run Claude Code on Amazon Bedrock, Google Cloud's Agent Platform, or Microsoft Foundry. Every eval run and every judge-scored grader is a real model call made with those credentials, so the job counts against that account's plan usage or API bill.